To check whether membership and groups are current in a Claude Enterprise organization that uses SCIM provisioning, an admin has two options. For a downloadable copy of the member list as it stands now, go to Organization settings > Members and click "Export CSV". For the record kept by the WorkOS integration, which receives updates from the identity provider, open Organization settings > Organization and access and click "Manage SCIM".